# Reading the HIPAA status of a Claude Enterprise organization

The unified HIPAA configuration is an organization setting on Claude Enterprise plans, meant for organizations that handle protected health information and have a Business Associate Agreement (BAA) with Anthropic. Once it is applied, an Owner of the organization can turn on three Claude Code capabilities: cloud sessions, cloud scheduled tasks, and Remote Control. Because those capabilities depend on it, the first task is to establish whether the unified configuration is in place.

An Owner finds the answer at **Organization settings > Data and privacy**, in the area below the **HIPAA configuration** row. That area shows one of four states.

The first state is a row titled **Unified HIPAA configuration** that carries a check mark and has no button. This means the configuration is applied.

The second state is a row whose title ends in "HIPAA configuration" and which has an **Apply** button. The configuration isn't applied yet. Applying it is reserved for the Primary Owner, and the action is permanent. When the Primary Owner sees the button grayed out, hovering over it reveals the reason.

A third state resembles the second but means something different. A button labeled only **Apply HIPAA configuration** shows that the unified configuration isn't applied, and clicking that button won't apply it. An organization in this state contacts its Anthropic account team, or Anthropic Support if it has no account team.

In the fourth state, none of these rows or buttons appears. The page then can't settle the question, and the account team or Anthropic Support can confirm whether the unified configuration is applied.